Escalating a linked cloud account problem to Anthropic means contacting either your Anthropic account team or Anthropic support. A linked cloud account is an AWS account, Google Cloud project, or Azure subscription that an organization links in the Verification Portal. Whichever contact you pick, the message should carry your organization's name, the ID of the cloud account, and the exact message that you got. For an Azure subscription that won't link, for example, that means the organization name, the subscription ID, and the portal's message quoted as it appeared.